`createRedisState()` replaces `createMemoryState()` when the Chat SDK × Claude Managed Agents quickstart runs on multiple server instances. With `REDIS_URL` set, it makes the Chat SDK's message dedup hold across instances. That swap is one of two requirements. The other is sticky sessions on the conversation ID, routing each conversation to one instance. Turn serialization in `src/managed-agents.ts` is process-local, and two instances streaming the same session would each post every reply.